**The sandbox nonce on the GKE add-on**

A nonce, in self-hosted sandboxes for Claude Managed Agents, is a random value made for one sandbox alone. It is used on the GKE add-on, whose admission policy bans every kubelet-issued credential in a sandbox pod. There the `cma-dispatcher` pod creates the sandbox itself and places the nonce in a Kubernetes Secret that only the pod's `fetch` container, the one that proves the pod's identity, reads. The nonce is not single-use: the dispatcher accepts it each time it is presented while the sandbox exists, but only from the address of that sandbox's running pod.